The Helm chart `cma-sandboxes` installs the self-hosted sandboxes of Claude Managed Agents on a Kubernetes cluster. Its chart version equals the version of the sandboxes release, and the chart reuses that number as the tag of both container images, the dispatcher's and the sandbox's. By default it pulls them from `us-docker.pkg.dev/anthropic-public-registry/sandboxes`. A mirror, images you built, or pinned digests are chosen through the `image.*` settings instead.